**Why an imported server has a number after its name**

Lamar Anderson had already added an MCP server called `server` to Claude Code by hand. Later, on macOS, he ran the import from Claude Desktop, which also had a server called `server`, and afterwards he found two similar entries in his list.

```bash
claude mcp add-from-claude-desktop
claude mcp list
```

This is how the import handles names. Normally an imported server keeps exactly the name it had in Claude Desktop, provided that name uses only letters, numbers, hyphens, and underscores; a name with any other character is reported and skipped. When the name is already taken in Claude Code, the newcomer receives a numerical suffix, so Lamar's imported copy appears as `server_1`.

His other imported servers had no clash and show their Claude Desktop names unchanged. The import works only on macOS and WSL.